The JSDoc `@deprecated` tag is how SEP-2577, the Model Context Protocol (MCP) proposal created 2026-04-14 and now Final, marks Roots, Sampling and Logging items in the schema. Each deprecated item SHOULD receive the tag along with a brief explanation. The `roots` client capability shows the format in TypeScript:

```typescript
/**
 * Present if the client supports listing roots.
 *
 * @deprecated Deprecated as of this specification version. Will be included
 * in all versions released within one year, then may be removed.
 */
roots?: {
  listChanged?: boolean;
};
```

The field's definition is retained, and only the comment gains the tag.